The CA certificate behind a hotel chain's booking assistant expires next month. The operations engineer has penciled in a 3 a.m. outage to swap it, assuming that the old one must go before a new one can be trusted.

No outage is needed. The assistant reaches its private reservations MCP server through an MCP tunnel (a Claude Platform research preview feature), where Anthropic verifies inner TLS to the proxy against the registered CA certificates. A tunnel holds up to two active certificates so that old and new can overlap.

In the Claude Console, the order is:

1. Register the new certificate alongside the old one in the tunnel's **Certificates** section.
2. Redeploy the proxy with the new key pair.
3. Confirm that traffic is flowing.
4. Click **Revoke** on the old certificate's row.

The old entry doesn't vanish afterward. It remains in the list with a **Revoked** badge.